**Q: My filled-in CLAUDE.md for the claude-for-legal product-legal plugin sits in the old cache folder. I believe the cold-start interview carries it over for me. Correct?**

Yes, under two conditions. The `cold-start-interview` skill has a migration step that looks at the old cache path:

```
~/.claude/plugins/cache/claude-for-legal/product-legal/*/CLAUDE.md
```

If a populated CLAUDE.md is there, meaning one with no `[PLACEHOLDER]` markers, and no such file exists at the config path, the skill tells Claude to copy it to:

```
~/.claude/plugins/config/claude-for-legal/product-legal/CLAUDE.md
```

Claude is also told to show you what was migrated, so the copy does not happen out of sight.